Letting a Claude Agent SDK agent write down what it learns about a user requires no special mechanism in the Agent SDK workshop's Python demo. Ordinary `@tool`-decorated functions do the job. The demo's `make_memory_server()` supplies them as an MCP server entry, and both tool names are added to the allowlist:

```python
mcp_servers["memory"] = make_memory_server()
allowed_tools.extend(["mcp__memory__save_memory", "mcp__memory__list_memories"])
```

With those two lines in place, the agent can persist a note under a category by calling `save_memory(category, note)`.